# Migration note: stop-reason handling after enabling Resumable Messages (beta)

An existing Claude Messages API integration usually contains a handler that reads `stop_reason`, the response field explaining why Claude stopped generating. Resumable Messages, a beta feature, allow one turn to extend across several requests, and turning them on for a request changes which rules that handler must follow.

**Branches that switch procedure.** Five values move to the Resumable Messages procedure on requests that enable the feature: `max_tokens`, `tool_use`, `pause_turn`, `refusal` and `model_context_window_exceeded`. Requests without the feature keep the standard rules, so a service that sends both kinds needs both paths. The table lists the standard rules for three of the five.

| Value | Meaning | Action without Resumable Messages |
| --- | --- | --- |
| `max_tokens` | Output hit the `max_tokens` limit set in the request. | Increase the limit, or continue the response. |
| `pause_turn` | A server-tool loop used up its allowed iterations. | Resend the assistant content to carry on. |
| `model_context_window_exceeded` | The model's context window was filled by the response. | Consider the output cut off. |

**A branch to add.** The beta value `server_timeout` reports that the API ended a Resumable Messages request at or before its server timeout. Handling it takes two decisions:

1. Mark the content received so far as truncated.
2. Look at `stop_details.resumption`, and resume the turn if its type is `available`.

**Review questions for the change.** Does the handler know, for each response, whether its request enabled Resumable Messages? Does any shared helper raise `max_tokens` or resend assistant content for every request regardless of that setting? Does the code confirm the `available` type before it tries to resume?